# Two retries that look alike: one saves money, one wastes it

An agent on the Claude API can fail a task by producing wrong work or by running out of room. Retrying makes economic sense in the first case and seldom in the second.

**Wrong work, caught by a check.** Effort is the parameter that governs how much thinking, tool calling, and self-verification the model does. If tests or another check can judge each result, no single fixed effort level is the cheapest choice. It costs less to start every task low and send only the failures back at a higher level. With Claude Opus 5.5 on a SWE-bench Pro subset, 13% of tasks failed at `low`. Re-running those at `high` brought the solve rate to about 97% at about $0.17 USD per task, failed first tries included, against 95.3% at $0.29 USD for `high` throughout. Starting from `medium` also reached about 97%, at about $0.24 USD.

The saving is the reason to do this. The extra points come mostly from having a second try at all: re-running the failures of a `high` run at `high` again scores about the same and costs more. The check must also be trustworthy, since bad work that it approves never gets re-run, and each first-pass failure takes two runs of wall-clock time.

**Output cut off by the cap.** `max_tokens` limits one response, and the model cannot see the limit, so a low value does not make it write more tightly. A turn that needed more room is thrown away and billed anyway. Retrying under the same cap mostly fails again, and retrying under a larger cap means paying for the lost attempt as well. To spend less, lower effort, which the model does see.